**Q: Building a per-request token dashboard for streamed Claude calls in TypeScript. Do I need to count the chunks myself?**

No, the stream reports usage for you. In a Claude API stream, `message_delta` is the event for message-level updates, and it contains the usage information along with `stop_reason`. That makes it the event to read for tracking tokens:

```typescript
for await (const event of stream) {
  if (event.type === "message_delta") {
    console.log(`Output tokens: ${event.usage.output_tokens}`);
  }
}
```

Here `stream` is the object returned by `client.messages.stream(...)` in the Anthropic TypeScript SDK. Take care with the similar name `content_block_delta`, which carries incremental content such as text. If you only need the number after the response is done, `await stream.finalMessage()` returns a message with `usage.output_tokens` as well.